To receive a streamed Claude response through a Google Cloud project, first check which offering the code calls. Sending the request to a dedicated `:streamRawPredict` endpoint is the mechanism on Google's Agent Platform, which is Claude Models on Google Cloud (Google managed). Adding `"stream": true` to the body is the mechanism where Anthropic operates the Claude API, which is Claude Models on Google Cloud (Anthropic managed).